**Q: I need to review several hundred documents with Claude Managed Agents, and one agent reading them in sequence is slow. What fits this?**

Use dynamic workflows, part of the Managed Agents beta (header `managed-agents-2026-04-01`). They are meant for work with many pieces, such as large document reviews or cross-checking many sources. The agent writes a workflow, which is a program that runs many agents in phases and combines what they return. The server executes that program in the background as a workflow run, while the agent keeps working or ends its turn.

A run's agents can work at the same time, so the job can finish sooner than it would with one agent handling each piece in turn. Dynamic workflows need the `multiagent_20261001` type, which Amazon Bedrock doesn't offer.